A company that calls Claude through Amazon Bedrock, or through Claude Models on Google Cloud in its Google managed form, is using a platform operated by a partner. For visibility into access to its data there, the company turns to the transparency controls that the platform itself provides. Partner-operated platforms lie outside Anthropic's feature for recording human views by Anthropic personnel, which is called Access Transparency.